Most of Marek's work on the Model Context Protocol (MCP) has been documentation. He has been a Member for eight months, and he suspects that only programmers are ever put in charge of an area. He also isn't sure who would have to back him.

SEP-2148, the MCP Contributor Ladder (a Final process proposal created 2026-01-15), states that all contribution pathways can lead to Maintainer, the role with operational responsibility for a specific area. The pathways include code, specification work, documentation and community building. The scope of the role aligns with the type of contribution, so Marek's scope would follow his documentation work.

Two separate steps are involved beyond the role's other requirements. An existing Maintainer or Core Maintainer must sponsor him, and the Core Maintainers, who hold final authority over MCP's technical direction, must approve him. Fellow Members are not listed as sponsors for this role.